Claude Platform on AWS is the Claude API as operated by Anthropic, combined with three AWS pieces: AWS authentication, IAM access control, and billing through AWS Marketplace. A request sent through it goes directly to Anthropic's API. As a result, the models and API features available on Claude Platform on AWS are the same ones that the Claude API offers, and they follow the same release schedule. Claude Code can be configured to send its requests through this service.